A marketing manager at a furniture retailer wants to know which campaign brought in the most repeat customers last quarter. He doesn't write database queries, and he would like to type the question the way he would say it to a colleague.

Because the retailer keeps its data in Snowflake, the tool meant for him is Snowflake CoWork, a natural language analytics product powered by Claude. He asks his business question in plain English, and CoWork answers from the company's governed data. Snowflake's listing on the Claude Marketplace describes these answers as accurate and explains what they rest on: "Every response is grounded in Snowflake's semantic layer." CoWork is one of three Snowflake products that the listing says Claude powers, alongside Snowflake CoCo and Cortex Agents.